Live transcription in the Zoom Video SDK for Windows has two status values. One is `ZoomVideoSDKLiveTranscription_Status_Start` and the other is `ZoomVideoSDKLiveTranscription_Status_Stop`. The Windows API reference included with the partner-built Zoom plugin, in the GitHub repository anthropics/knowledge-work-plugins, shows the pair as members of a C++ enum. That enum's name has no underscores: `ZoomVideoSDKLiveTranscriptionStatus`.

```cpp
ZoomVideoSDKLiveTranscriptionStatus status = ZoomVideoSDKLiveTranscription_Status_Start;
```